A ski-resort lift-status product keeps its MCP server on a machine whose address falls outside the private network ranges. A teammate suggests switching off address checks altogether, while the developer would prefer to permit just that one machine.

The MCP tunnel proxy, part of MCP tunnels on Claude Platform (research preview), controls outbound connections with `upstream.allowed_ips`. It lists the IPv4 CIDR ranges or single addresses that the proxy is allowed to connect to, and it defaults to the RFC1918 private ranges. An address beyond those ranges is therefore not covered by the default, and the developer can add that single address to `upstream.allowed_ips`.

The teammate's idea corresponds to `upstream.disable_ip_validation`, which defaults to `false` and disables upstream IP validation entirely when turned on. The two fields are mutually exclusive, so a configuration uses one or the other and never both.